`effort` on Claude Sonnet 5 takes five values in the Claude API: `low`, `medium`, `high`, `xhigh` and `max`. Adaptive thinking is on by default, so a request that omits `thinking` runs adaptive. The manual `budget_tokens` setting is removed. Sampling parameters with non-default values are rejected, and on API version `2026-10-21` the rule is stricter: any sampling parameter value is rejected.